**Identity, version and beta flag on an MCP tunnels request**

Any HTTP call that manages an MCP tunnel on Claude Platform, a research preview feature, has to state three things in its headers. The caller's credential, a token from a Workload Identity Federation exchange, goes in `Authorization` as `Bearer <token>`. The version value `2026-10-21` goes in `anthropic-version`. The beta identifier `mcp-tunnels-2026-06-22` goes in `anthropic-beta`. None of the three is optional on any endpoint of the Tunnels REST API (`/v1/tunnels`).